A platform engineer reporting weekly Claude Code adoption has learned that summing daily "distinct" figures usually double-counts. He wonders whether the weekly session number he gets back can be trusted.

He is using `GET /v1/organizations/analytics/users`, the List User Activity endpoint for organizations on a Claude Enterprise plan, called with an API key that has the `read:analytics` scope. The field in question is `claude_code_metrics.core_metrics.distinct_session_count`. In date-range mode (a request with `starting_date`) and on aggregated rows (such as those grouped with `group_by[]=rbac_group_id`), this value is indeed built by adding the per-day distinct counts. Double-counting is not a practical concern here, because a Claude Code session essentially never crosses from one UTC day into the next. The sum is, in practice, the true number of distinct sessions, and he can report it without recomputing.